**Two surfaces, two bodies of knowledge**

Anthropic offers two surfaces for building applications, and the `claude-api` Agent Skill teaches Claude about each. Python, TypeScript, C#, Go, Java, PHP, Ruby and cURL are covered on both.

**The Messages API** is the primary surface. It handles single requests, streaming chat, tool use, batch processing, prompt caching, structured outputs and custom agent loops. For this surface the skill carries:

- SDK documentation per language: installation, quick start, common patterns and error handling.
- Tool use guidance for function calling, with the beta tool runner where it is available.
- Streaming patterns for chat UIs and incremental display.
- Offline batch processing, which runs at 50 percent cost.
- Prompt caching advice on prefix-stability design, breakpoint placement and a silent-invalidator audit.
- Current model IDs, context window sizes and pricing, plus common integration pitfalls.

**Claude Managed Agents (beta)** is hosted by Anthropic. It runs server-managed stateful agents, with Anthropic-hosted tool execution, persistent agent configs and a sandbox per session. Here the skill's language-specific docs explain how to create persistent agents, start sessions, stream events and handle tool confirmations. It also documents client patterns: lossless stream reconnect, the `processed_at` queued/processed gate, interrupt handling, file-mount pitfalls and credential handling.

| Need | Surface |
| --- | --- |
| Overnight offline processing at half cost | Messages API, batch processing |
| An agent loop that the developer writes | Messages API |
| Stateful agent with per-session sandboxes | Claude Managed Agents (beta) |

Managed Agents is not supported on every platform. The skill records which platforms support it, and on the others the alternative is the Messages API with tool use.